**Q: Everything I read about baseline runs says "run your eval." We don't have one. Is there another way to measure Claude API cost per task?**

Replay a representative sample of your real requests. Total the four token counts per task, not per request: regular input, cache writes, cache reads and output, each priced at its own rate from the pricing page.

The replay is a paid run that spends real API money, so state the expected cost and get approval before starting it. Check history first as well, because usage and cost reports or logged `usage` objects can give a baseline for free.

A replay measures cost only. Without an eval, tradeoff levers such as effort or model choice stay marked "needs an eval before applying".